**Four inferences about interleaved thinking that turn out wrong**

Interleaved thinking is reasoning that Claude does after a tool returns and before its next tool call or its answer. Each inference below sounds sensible, and each one conflicts with the feature's published availability.

**"Models that share a version number share a platform."** Microsoft Foundry (hosted on Azure) disproves this. Claude Sonnet 5.6 has interleaved thinking Available there through the Messages API, while Claude Opus 5.6 is missing from that list. A Foundry user finds Claude Opus 5.6 listed for the feature only under the option hosted on Anthropic.

**"A header named after the feature must go on every request."** The beta header `interleaved-thinking-2025-05-14` is required for two models on the Messages API: Claude Haiku 4.5 and Claude Opus 4.5, which also need the deprecated extended thinking. Claude Opus 5.5, Claude Sonnet 5, Claude Haiku 5.5 and the other models with Available status are not listed as needing it. On the Messages API the feature is on by default as part of adaptive thinking.

**"The Anthropic-hosted Foundry option must include Managed Agents."** Neither Foundry option has a Managed Agents entry for interleaved thinking. Hosted on Anthropic or hosted on Azure, the Messages API is the only API listed.

**"Eligible for zero data retention means eligible without conditions."** A workload that needs zero data retention can use interleaved thinking on `/v1/messages`, since the feature is eligible. The eligibility carries a condition, though: restrictions apply to Covered Models, so the choice of model still has to be checked against those restrictions.